`BetaManagedAgentsFileResourceParams` appears twice in the Anthropic Go SDK call that attaches an uploaded file to an open Claude Managed Agents (beta) session: as the field name inside `anthropic.BetaSessionResourceAddParams` and as the type of that field's value. The value holds `FileID`. `client.Beta.Sessions.Resources.Add` returns a resource with an ID of its own, separate from the file's.

```go
resource, err := client.Beta.Sessions.Resources.Add(ctx, session.ID, anthropic.BetaSessionResourceAddParams{
    BetaManagedAgentsFileResourceParams: anthropic.BetaManagedAgentsFileResourceParams{
        FileID: file.ID,
    },
})
if err != nil {
    panic(err)
}
fmt.Println(resource.ID) // "sesrsc_01ABC..."
```